Late in a long Claude Code session, a developer finds that a routine step is refused again and again. He has retried five times. The denial includes these words:

```text
a safety check separate from auto mode blocked this request because of earlier conversation content
```

Auto mode sends the conversation to a classifier model to decide whether to approve an action automatically. Here, content already in the conversation triggered a safety filter on the API when that request was sent. The denial is not a judgment about his action, and Claude Code tells Claude so and directs it to continue with other tasks rather than retry.

More retries won't help, because the same conversation content will trigger the filter again. In an interactive session, he can switch to a different permission mode and approve the action when prompted. He can also start a fresh conversation without the triggering content.